**Fail-fast is my habit, so my Java consumer exits on the first error event from a Claude Managed Agents session. Anything wrong with that?**

Yes: an error event does not mean the session is done. Work can stay open after it, and exiting at that point leaves later events unread. When `event.isSessionError()` is true, report the problem and move on to the next event:

```java
if (event.isSessionError()) {
    System.out.println("\n[Error]"); // work can stay open, so keep streaming
} else if (event.isSessionStatusTerminated()) {
    break;
}
```

Save your exits for the two events that call for them. One is `isSessionStatusTerminated()`, shown above. The other is `isSessionStatusIdle()` with a stop reason other than `requires_action`, the reason that signals the session is waiting on your client.